**Architecture decision record: Activity Feed events are history, reads are current state**

**Status:** accepted.

**Question.** Our configuration viewer shows what each Claude Tag Bundle contains and which Slack channels use it. Can it be built by replaying Activity Feed events alone? We use the Claude Tag API, which is in beta and available to Claude Enterprise organizations only.

**In favor of replay.** One feed query returns changes from both claude.ai and the API, because both record the same events apart from a few exceptions, such as replacing a secret.

**Against replay.**

- *Gaps in time.* Events exist only for changes made while the Compliance API is on. Anything changed before it was first turned on, or while it is off, is absent.
- *Events with nothing behind them.* After a `503` on a change to a Bundle's credentials or domain entries, the feed can hold events although nothing was stored.
- *Missing or thin events.* After a `503` on a plugin change, there might be no event. After a `503` on a repository change, there can be an event whose list of repository changes is empty.
- *Implied detachments.* Removing a channel detaches its Bundles, and the feed records no event for each Bundle.

**Decision.**

1. The viewer uses the feed for its change timeline.
2. Whenever a Bundle change returns `503`, the viewer reads the part that was being changed: the repository lists, the plugin list, the credential list, or the domain entries. What the read returns is what we display.
3. The replay logic handles `ccr_agent_deleted` by closing every attachment for that channel, without waiting for `ccr_agent_proxy_profile_unbound`.

**Consequence.** The timeline and the displayed contents can disagree after a `503`, and the viewer labels the read as the stored state.